Claude for M365 works inside Excel, so the memory available to Excel matters for large workbooks. The 32-bit version of Excel can use up to 4 GB of memory when it runs on 64-bit Windows. For large workbooks, use 64-bit Office instead of the 32-bit version when you work with Claude.